# Automatic retries in the Claude API SDKs

A request sent through a Claude API SDK gets up to three attempts by default: the original call and two retries. The retry count is a client setting whose spelling depends on the language.

| SDK language | Client setting |
| --- | --- |
| Python | `max_retries` |
| TypeScript, PHP | `maxRetries` |
| Java | `.maxRetries()` |
| C# | `MaxRetries` |
| Go | `option.WithMaxRetries()` |
| Rust | `.max_retries()` |

Setting the value to `0` disables retries.

After each failed attempt the SDK makes two separate decisions. The first is whether to try again. When the response carries an `x-should-retry` header, its value of `true` or `false` settles the question. When the header is absent, the SDK repeats the request after connection errors, timeouts, and the statuses 408, 409, 429, and 500 and above. The Go SDK is narrower for some create methods, which it retries in fewer cases.

The second decision is how long to pause. A `retry-after` header sets the wait when the response includes one. Without it, the SDK applies exponential backoff, meaning progressively longer pauses, from 0.5 to 8 seconds. An application that calls the Claude API without an SDK takes on this work itself: it follows both headers, uses backoff, and caps the number of retries.

A cap matters especially for 429 responses. A 429 can mean that the organization reached its monthly spend cap, and that error keeps failing until access resumes. The Messages API marks this case with the error code `enforced_spend_limit_reached`. Other APIs that return the same 429, such as Claude Managed Agents, leave the code out. There only the `message` text differs from a rate-limit response, and code shouldn't match on it, so retries after a 429 should be limited.